# Amazon Bedrock and prompt caching in Claude Code

Amazon Bedrock does not offer the same prompt caching behavior for every model that Claude Code can use there. Three things vary by model: whether prompt caching is supported, the minimum prefix length that can be cached, and whether the one-hour time to live (TTL) is available. If your cache token counts remain at zero, look up the supported models, regions, and limits in Amazon Bedrock's prompt caching documentation.